**Our CRM is retiring static tokens in favor of signed JWTs. Can I edit the existing Claude Tag credential to follow?**

You'll need a new credential. In the Claude Tag API (beta, Claude Enterprise organizations only), a credential's type is fixed once it's added, so a `bearer` credential can't become `oauth2_jwt_bearer` through an update. Any update that sends the `auth` object must carry `type`, and the value has to be the credential's existing one. To move to another type, remove the old credential with `DELETE /credentials/{credential_id}`, then add the replacement with `POST /credentials`. Both paths sit under `https://api.anthropic.com/v1/organizations/claude_tag/bundles/{bundle_id}`.